To learn how often the network at a remote ski-wax factory drops requests, a developer writes a Python probe that calls the Claude API and counts failures. She wants each call tried exactly once. The weekly inventory summary on the same machine needs the opposite: more persistence than usual.

Both needs are met by `max_retries` in the Anthropic Python SDK. Its default is 2, so a retryable failure (a connection error, 408, 409, 429, or 500 and above) is repeated before the probe sees it. A value of `0` disables automatic retries. The setting goes on the client, or on one call through `with_options()`.

```python
import anthropic

client = anthropic.Anthropic(max_retries=0)  # probe: no retries

client.with_options(max_retries=5).messages.create(
    model="claude-opus-5-6",
    max_tokens=1024,
    messages=[{"role": "user", "content": "Summarize this week's stock counts."}],
)
```

The summary call gets 5 retries while the client stays at 0.